Marco administers Claude Platform on AWS for a game studio. He tried to register the studio's own encryption key using the friendly alias his team gave it in AWS, and the request was refused.

In `POST /v1/organizations/external_keys`, the endpoint that creates a CMEK external key config for an organization, an AWS `provider_config` needs `type: "aws"` and `kms_arn`. That field is the full ARN of the AWS KMS key, up to 2048 characters. Claude Platform on AWS adds two rules: alias ARNs are rejected, and the organization's own key must be a single-Region key. Marco should look up the ARN of the key itself, confirm that the key is single-Region, and send this body:

```json
{
  "provider_config": {
    "type": "aws",
    "kms_arn": "arn:aws:kms:us-east-1:111122223333:key/abcd1234-5678-90ab-cdef-000011112222"
  }
}
```